**Same tool, twenty inputs: which pattern fits?**

Checking budget compliance for 20 employees means running the same lookup 20 times, and traditional tool use on the Claude API returns to the model for each one. The alternative is to let Claude Opus 5.6 write one script that iterates over the list and awaits the tool for every entry inside a code execution container. The count of model round trips drops from N to 1, whether the items are employees or sales regions. This approach is called batch processing with loops, a pattern of programmatic tool calling. It needs the `code_execution_20260120` tool version or a later one, and Claude Haiku 4.5 doesn't support it.